A systems administrator named Tomasz deploys the local Microsoft 365 connector for Claude Desktop at a logistics company. He left the connector's `managedMcpServers` entry without a `scope` field, and his manager now wants a list of exactly which Microsoft permissions staff are asked for when they sign in.

When the entry has no `scope` field, the connector requests the standard read set at sign-in. It consists of ten scopes:

```
User.Read
Mail.Read
Mail.Read.Shared
Calendars.Read
Calendars.Read.Shared
Files.Read.All
Sites.Read.All
Chat.Read
OnlineMeetings.Read
offline_access
```

Tomasz can hand that list over as it stands. Write scopes and optional read scopes such as `People.Read` or `Notes.Read` are not in it. Requesting a different set means listing scopes in the `scope` field.